To make a first review readable by a program, the Claude Cookbook's scheduled repository reviewer (Claude Agent SDK, Python) spells out the answer's rules in the prompt. Only correctness or security problems that point at a file and function count as findings. Any finding makes the verdict "concerns", a clean repository makes it "ok", and the id built from `f"review-{uuid.uuid4().hex[:8]}"` must come back in `review_id`. These instructions form `FIRST_PROMPT`.

```python
FIRST_PROMPT = (
    f"Scheduled review {FIRST_REVIEW_ID} of the repository in the current "
    "directory. "
    "Read the source files and report correctness or security problems you can "
    "point at a specific file and function. Give each finding a summary of "
    "one or two sentences and an id of the form "
    'F1, F2, and so on. Use the verdict "concerns" when you report at least one '
    'finding and "ok" when the repository looks clean. Echo '
    f"{FIRST_REVIEW_ID} back as review_id."
)
```